The code execution tool supplies the container that Agent Skills run in on the Claude API, which makes it mandatory for any Messages API request that uses Skills. Skills are directories of instructions, scripts and resources, and Claude works with them through bash commands in that container. Listing a Skill in `container.skills` is only half of the setup; the tool has to be included too, for pre-built and custom Skills alike.